**My Atlas ontology has types, but no actual equipment or sites in it yet. How do those get added?**

Those are instances, and the `map-instances` component of the Timebase Atlas plugin adds them. According to the plugin's Claude marketplace listing, `map-instances` populates a Timebase Atlas domain by authoring instance maps, which are `.map.json` definitions. The instances it creates include equipment, sites and tags, along with the relationships between them. The listing also mentions static values among what the maps can supply. Designing the entity types themselves is handled by a different component of the same plugin, `build-domain`.